Twelve tools appear on the Claude marketplace listing for Parallel Search, though which ones are available varies with the user's account and client. Four have names beginning with `web_monitor_`: `web_monitor_create`, `web_monitor_list`, `web_monitor_events` and `web_monitor_cancel`. The remaining eight are `web_search`, `web_fetch`, `web_research`, `web_decisions`, `find_verticals`, `search_vertical`, `image_search` and `send_feedback`. Together they make up the Parallel Search plugin's tool list.